**Q: My Claude Agent SDK agent works in one repo but also has to read a shared library that lives in a sibling folder. How do I let it in, and will it pick up that folder's config too?**

Add the sibling folder's path with the `additionalDirectories` option in TypeScript or `add_dirs` in Python. That lets the agent's tools reach files outside the working directory, which is the directory set by `cwd`.

Don't count on it for configuration. Additional directories grant file access, not configuration. The working directory is what Claude Code reads to determine which project's settings and hooks load, so keep `cwd` on the repo whose setup you want and list the shared library as an extra path.